**Q: I assume Anthropic only sends a small slice of its internal business data questions to Claude. Is that right?**

No, the share it reported was large. In its June 3, 2026 article "How Anthropic enables self-service data analytics with Claude", Anthropic said that 95% of its business analytics queries were automated via Claude. Accuracy on those queries was about 95% in aggregate, so the two figures look alike but measure different things: one is coverage and the other is correctness. Anthropic described the work as often rote and repetitive, and said that giving it to Claude let its data science team focus on more strategic work such as causal modeling, forecasting and machine learning.